**Which organization does this API key belong to?**

Suppose a developer finds a Claude API key in an environment variable and is unsure of the organization behind it. The key itself can settle the question: a request authenticated with it can return the ID and the name of its organization. The developer sends that key to the Get Current Organization endpoint, `GET /v1/organizations/me`, and reads the answer from `id` and `name` in the response.

```json
{
  "id": "12345678-1234-5678-1234-567812345678",
  "name": "Organization Name",
  "type": "organization"
}
```